**Big files: does Claude's WeTransfer plugin help with those?**

According to its listing in the Claude marketplace, it does. One of the capabilities that the listing gives for the WeTransfer plugin is to "Send large files without bloating the conversation". The files are uploaded to WeTransfer, and you either get a download link back or have WeTransfer email the transfer to recipients. One condition applies to large files as it does to any others: each transfer is created in your own WeTransfer account, so it follows the limits of your WeTransfer plan.